**Usage limits and length limits in Claude**

Claude enforces two kinds of limits that are easy to confuse. A usage limit is set by your plan and applies within a five-hour session. A length limit concerns the size of the message you are trying to send.

The usage limit announces itself in two stages. As you get close to your plan's limit in a five-hour session, Claude displays the warning "Approaching 5-hour limit." If you reach the limit after that warning, a blocking error appears: "5-hour limit reached - resets [time]." The time in that message tells you when Claude becomes available to you again.

Paid users who have enabled usage credits in Usage settings see different wording: "5-hour limit resets [time] - continuing with usage credits." Only members with access to usage credits ever see this version.

A length limit error has a different cause. It appears when your message exceeds the maximum input length allowed, and it reads: "Your message will exceed the length limit for this chat. Try attaching fewer or smaller files or starting a new conversation." The error means that the message is too long and has to be shortened before you send it.

On paid plans with code execution enabled, length errors are uncommon. Under those two conditions, Claude manages a long conversation automatically by summarizing earlier messages when the context limit is approached, so most of these users rarely meet the error during normal use.

The text of each message identifies its type. A mention of "5-hour limit" points to plan usage, and a mention of "the length limit for this chat" points to input size.